Evaluation of a Claude ticket routing solution determines whether it is production ready. The process runs the ticket classifier on test cases, which must be developed beforehand, and measures its performance. Those results are then judged against the success criteria and thresholds that the team established earlier in the project.